Step 3 of the Skill Creation Process in the plugin-dev plugin's skill-development skill, "Create Skill Structure", sets up the directories and the required SKILL.md file for a Claude Code plugin skill:

```bash
mkdir -p plugin-name/skills/skill-name/{references,examples,scripts}
touch plugin-name/skills/skill-name/SKILL.md
```

This differs from the generic skill-creator, which uses `init_skill.py`. Plugin skills are created directly in the plugin's `skills/` directory with a simpler manual structure.